A plumber who owns her own firm dislikes marketing reports that say things went well without figures, in jargon she never uses.

The growth-pulse skill in Anthropic's Small Business plugin sets writing rules for Claude, applied with the exact structure in `reference/output_template.md`. Numbers lead and words follow: in place of "paid social performed well," the skill's model sentence is "paid social drove 41 leads at USD 18 each, down from USD 31 last month." Every number carries its comparison, because a figure with no baseline is a missed insight. The specific campaign, product, channel or customer is named, since "Some campaigns underperformed" is unusable.

Marketing vocabulary the owner doesn't use is avoided, so "top of funnel velocity" becomes "how many new leads came in and how fast." Only sections with real data are included, and one with nothing worth saying reads "No material change."